**Decision guide: reading the result of `quickdesign spy add`**

In the QuickDesign CLI, `quickdesign spy add <facebook-input> --human` registers a brand in Spy Brands, the competitor ad library. The QuickDesign skill gives Claude a different next move for each kind of result.

**The command returns a 409.** The Facebook page is already in the library, often under a name or spelling that differs from the user's. The existing `brandId` appears in stderr. Claude uses that ID straight away; it neither force-adds nor puts another question to the user.

**The add succeeds with `ad_count: 0`.** Either the brand runs no active Meta ads, or the first scrape, `fetchEnrichAndSaveBrandAds()`, failed silently or timed out. The skill describes the first case as common for premium or editorial brands such as Aimé Leon Dore, and attributes the second most often to a 504 on the Playwright fallback path. Opening this address in a browser settles the question:

```
https://www.facebook.com/ads/library/?active_status=active&view_all_page_id=<page_id>
```

- An empty page means there was nothing to scrape. Accept the result and move on.
- Visible ads mean a partial failure. The brand row is otherwise correct, but there is no `quickdesign spy refresh-ads` subcommand yet to retry with, so Claude reports it to the user as a known follow-up.

**The add succeeds with ads.** After showing the user what was registered so that its identity can be checked, Claude resumes whatever the user first requested. One typical continuation is:

```bash
quickdesign spy brand-ads <new-id> --status active --sort most_impressions --human
```

Other continuations include `spy best-ads` and a Brand DNA scrape.